"Dignity-driven AI" is the name that Alistair Stephenson, Chief Strategy and Impact Officer of the National Domestic Workers Alliance, gives to the approach behind Ask Aya, the organization's support tool built on Claude. He defined it in Anthropic's case study: "Dignity-driven AI is the type of AI that serves the people most affected by technology, and where those people aren't treated as an afterthought or a focus group."